# Code review: a blanket retry loop around webhook administration

The Python SDK helper below creates organization webhook endpoints, a Claude API beta feature managed through the Admin API. It retries every failure in the same way.

```python
client = anthropic.Anthropic()

def register(url, name, events):
    for attempt in range(10):
        try:
            return client.beta.organization.webhooks.create(
                url=url, name=name, enabled_events=events
            )
        except Exception:
            continue
```

**Keep a retry for concurrent changes.** When another request alters the organization's endpoints at the same time, the API answers `409`, and retrying is the right response. Limit the attempts, since `409` also covers two enabled endpoints sharing a URL.

**Stop on `403`.** The account's role is missing a permission, and the error states which one. The loop discards that message, so surface it instead.

**Stop on `404`.** One cause is a kind of credential that these requests don't accept. Another is a missing `anthropic-beta: webhooks-2026-10-07` header, although the SDK sends that header for this code. Repeating the identical request fixes neither.

**Stop on `400`.** If this helper runs once per team, it may reach the ceiling of 32 organization webhook endpoints. A create that would produce a 33rd is refused with a `400`.

**Treat `500` as a possible key problem.** If the default workspace uses a customer-managed encryption key and Anthropic can't use it, create, update, and replace-secret requests usually fail across all endpoints. Other calls won't help much with diagnosis. List fails if even one endpoint depends on the key, while get, delete, and deliveries of every event type fail for the dependent endpoints. Raise an alert about the key instead of looping.

**Don't fail silently.** After ten failures the function returns `None`. Raise the last error.